"Where exactly does the cached part end?" asks a developer whose agent has Claude drive a desktop music-library app, retagging albums with mouse and keyboard. He would like the cache to stop partway through the desktop actions and is looking for a per-action place to mark that.

The agent uses the Claude API's computer use toolset, whose members load as one definition. For that reason a `cache_control` marker is not accepted in any member's `configs` entry.

A prompt caching breakpoint for computer use is set on the toolset entry itself, by adding `"cache_control": { "type": "ephemeral" }` to that entry in `tools`. It lands after the toolset's definition, so the whole toolset falls inside the cached prefix, together with any tools listed before it. If the computer use entry is the last item in `tools`, that one marker caches all of the request's tool definitions.